Anyone migrating a Claude Mythos 5 workload from the Claude API to Amazon Bedrock (bedrock-runtime) should know that this model isn't on the bedrock-runtime list for SDK retries after a refusal. No other model drops off in that move: the remaining eleven of the Claude API's twelve stay supported. The retries are provided by client-side fallback, middleware in the Claude SDKs with beta status on the Messages API.